A sales representative once booked a very cheap fare, paid extra for her sample case, landed far outside town and spent the savings on a ride to her meeting. She now wants comparisons that count everything between her front door and the city centre.

LetsFG, a travel plugin in the Claude marketplace, prices the whole trip rather than the ticket alone. Its total includes bags, airport transfers and Uber into the city. LetsFG gives the reason directly: a cheap flight to the wrong airport should not fool the traveller. When the representative asks Claude for flights with the plugin added, a low fare into a distant airport is weighed together with the cost of her luggage and of getting into town.